A plugin marketplace in Claude Code is a catalog of plugins that a repository defines in its `.claude-plugin/marketplace.json` file, and you can create one yourself. Your marketplace runs alongside Anthropic's, such as the official `claude-plugins-official` marketplace. The Claude Code docs cover this under "Create a marketplace". Anthropic doesn't review third-party marketplaces.